**Availability of multilingual support**

For multilingual support, Claude Platform lists availability on every Claude model. The capability, which lets Claude read and write text in many languages, is always on in the Messages API and always on in Managed Agents. A developer therefore has nothing to switch on before sending non-English text through either API. Model IDs covered include `claude-opus-5-6`, `claude-sonnet-5-6`, `claude-haiku-5-5` and `claude-fable-5-2`.